**Owner control over connected apps in Claude artifacts (Team and Enterprise)**

Owners on Claude's Team and Enterprise plans have an off switch that relates to how artifacts use connected apps, and it applies to the whole organization. Artifacts are the designs, documents, dashboards, and small tools Claude builds. Connected apps are services like Asana, Google Calendar, and Slack that an artifact can read from and write to. The Artifacts admin guide for Team and Enterprise plans covers this control.